`client.WithRawResponse.Messages.Create(...)` shows where `WithRawResponse` belongs in the Anthropic C# SDK: immediately after the client and before `Messages`. A Claude API call written this way returns the HTTP response. From that object, code can read the response headers and the request id.

```csharp
AnthropicClient client = new();

using var response = await client.WithRawResponse.Messages.Create(new MessageCreateParams
{
    Model = "claude-opus-5-6",
    MaxTokens = 1024,
    Messages = [new UserMessageParam { Content = "Hello" }],
});

Console.WriteLine(response.RequestID);
```